A developer runs a customer-support product on Claude and sends traffic from every client through one shared workspace. One client, a retail chain, now wants to supply its own storage bucket and have its own staff look over flagged activity. The developer needs to know how that client's requests get connected to that bucket.

Enterprise Frontier Safeguards (EFS) on Claude Platform handles this through a dedicated workspace. The developer links a workspace to the retail chain alone, with the chain's bucket attached, along with the chain's key if it has one. The product then sends the chain's traffic through that linked workspace. Review sits with the customer in this arrangement: the chain's own team reviews its Safety Cases, the EFS records that its team can read in the bucket.